**In Claude Code I keep mixing up `skills` on a subagent and `context: fork` on a skill. Both combine a skill with a subagent, so aren't they the same thing?**

They approach it from opposite ends. With the `skills` field, you start from the subagent: its definition controls the system prompt, and it loads the content of the skills it lists. With `context: fork`, you start from the skill: it runs in a subagent, and its content gets injected into whichever agent you specify.

So use `skills` when you are defining a subagent that needs certain skill content preloaded, and `context: fork` when you are writing a skill that should run in a subagent. One thing is common to both: the subagent begins with none of your conversation history.